A language-school group's admissions team already reaches its tools from Claude, and now the scheduling team wants its own deployment in the same cluster. Following the standard commands word for word would put the admissions stack at risk.

The setup steps for a Claude Enterprise MCP tunnel name the install `mcp-tunnel`, and reusing an existing install's name can replace the stack that is running. Pick a different install name containing `mcp-tunnel`, such as `mcp-tunnel-scheduling`, when any of these holds:

- A tunnel stack is already running in the `mcp-tunnel` namespace.
- With Argo CD, an Application or an earlier install's namespace has that name already, unless you are reusing your files after a compromise.
- You want a different release name.

The new name replaces `mcp-tunnel` in every step and command for that install only, the namespace included. The existing install stays untouched.